**Four short questions about where computer use runs**

*Can a Claude Managed Agents deployment use the computer use tool?*

No. The computer use tool, which gives Claude screenshot, mouse, and keyboard control of a desktop, is not available in Claude Managed Agents. Developers reach it through the Messages API by calling `/v1/messages` with the `computer` toolset or tool. A single entry in `tools` declares the toolset:

```json
{"type": "computer_toolset_20260801"}
```

*Who keeps the screenshots?*

The developer does. Computer use is a client-side tool, which means the developer's application runs each call. Screenshots and files are captured and stored in the developer's environment, not by Anthropic. The tool is eligible for zero data retention (ZDR), with one qualification: restrictions apply to Covered Models.

*What is its HIPAA status?*

The computer use tool is eligible for HIPAA readiness. Both the HIPAA status and the ZDR status apply to one endpoint, `/v1/messages` used with the `computer` toolset or tool.

*Is it the right tool when every step happens on a website?*

The browser use tool is the closer fit in that case. It lets Claude navigate webpages, read them, and interact with them in a browser environment that belongs to the developer. A job such as opening a site, reading a results table, and filling in a web form never leaves the browser, so it matches the browser use tool. A job that also has to click through a desktop application goes beyond webpages, and desktop interaction is what the computer use tool provides.